**I'm confused. One teammate says to isolate credentials per install on our Claude Enterprise MCP tunnel, and another says to share them. Who's right?**

Both are, about different credentials. An install is one copy of the tunnel stack on a cluster or host, and the best practice splits this way:

| Credential | Practice | Reason |
| --- | --- | --- |
| Connect token | One for each install | Revoking one keeps the other installs connected |
| Certificate authority (CA) | Your own CA, shared between clusters | The tunnel keeps room for a CA replacement |

The CA advice comes from a limit. A tunnel holds at most two CAs, and each install with a setup token adds one. Your first teammate's rule therefore fits connect tokens, while your second teammate's rule fits the CA.